Consultants at an interior-lighting firm put a cost code on individual Claude chats and sessions rather than on whole projects. The developer's hand-built report URL asks for project labels only and wants those chat labels counted.

The Claude usage and cost endpoints (beta, header `analytics-usage-cost-2026-08-24`) include chat and session tags when `claude_apps` replaces `claude_project` in the tag forms. A group-by value starts with `tags.`, and a filter starts with `tags[`:

```
group_by[]=tags.claude_apps[cost_code]
tags[claude_apps][cost_code][]=CC-4410
```

The first line returns one row per value of the tag. The second keeps only usage with the value `CC-4410`. A filter's keys and values are part of the URL, so they can appear in request logs. Grouping by the tag and reading the rows for that value keeps the value out of the URL, though the key `cost_code` is still there. In cURL, `-g` sends the brackets as written.